**Code review question: our Claude login request builder always adds `user_profile_id`, `connection_auth_target`, and an empty `request_uri`. Harmless boilerplate, or remove?**

Remove them. Signing in with Claude (beta) doesn't use `user_profile_id`, `connection_auth_target`, or `connection_type`, and all three should be left out of the authorization request.

`request_uri` is conditional. It belongs in the request only after your app has made a pushed authorization request (PAR), in which the parameters go in a request body to the PAR endpoint. Its value must be the one that the PAR endpoint returned. If your builder produces standard authorization requests with the parameters in the query string, there is no such value, so `request_uri` should be absent.